"Start and scaffold" is the first phase, Days 1–30, of the 90-day AI pilot roadmap in Anthropic's Enterprise AI Transformation Guide for Life Sciences. The organization convenes its steering committee, confirms the executive sponsor, agrees on decision rights and sets a meeting cadence that keeps pace with execution. It also picks one or two lower-risk, high-value pilots, such as scientific documentation or literature review, and defines exactly which workflow each lives in. The guide notes that this groundwork produces no output yet but determines whether the next sixty days hold up.